A typical error below 2% applies to several distinct counts when the Claude Enterprise List User Activity endpoint (`read:analytics` scope) is queried over a range from `starting_date` to `ending_date`. An aggregated row returns null for them if no distinct count can be computed. Within `chat_cowork_unified_metrics`, which tracks Chat and Cowork unified (Cowork's features in claude.ai chat), the affected `chat` fields include `distinct_projects_used_count`, `distinct_skills_used_count` and `distinct_files_uploaded_count`. In `sessions`, they are `distinct_session_count`, `distinct_skills_used_count`, `distinct_plugins_used_count`, `distinct_connectors_used_count` and `sessions_with_file_edits_count`.